An administrator who wants proof that the environment variables in Claude Code's managed settings arrived on a Claude for Government device (early access) can look at the auto-update status before anyone signs in. The settings' `env` block includes this entry:

```json
"CLAUDE_CODE_DISABLE_NONESSENTIAL_TRAFFIC": "1"
```

When the block has arrived, copies from the standard installer or npm name that variable as what disabled auto-updates. A copy installed through Homebrew, WinGet, or a Linux package says instead that the package manager handles updates. The terminal command that prints this status is `claude doctor`.